**I'd like a leaner Claude Code: no auto mode, no background agents, none of the built-in skills, no link handler. Which settings do that?**

Each of those has its own key:

- `disableAutoMode` removes auto mode from the permission mode cycle.
- `disableAgentView` turns off background agents and agent view.
- `disableBundledSkills` turns off bundled skills, and bundled workflows along with them.
- `disableDeepLinkRegistration` stops Claude Code from registering the `claude-cli://` handler.

Note the side effects: turning off background agents takes agent view too, and turning off bundled skills takes bundled workflows. All four keys are allowed in any settings file, whether user (`~/.claude/settings.json`), project (`.claude/settings.json`), local (`.claude/settings.local.json`) or managed by your organization.